**Q: My law firm spend review in Claude Cowork finally comes out how I like it. How do I keep it?**

Turn it into your own skill, a saved version of the work that runs with your guidelines and format from then on. First tell Claude your variance thresholds and your talking-point format, which takes a few minutes of conversation. Then send:

```
Make what we've done in this task so far into a skill called /counsel-spend-review.
```

Review the skill afterwards, and save it if Claude hasn't already done so. The time to do this is once the prompt is producing the outside counsel review the way you want.